**Claude Messages API over raw HTTP: URL and headers?**

The URL is `https://api.anthropic.com/v1/messages`, and the request carries three headers. `Content-Type: application/json` declares that the body is JSON. `x-api-key` holds your API key, here read from the `ANTHROPIC_API_KEY` environment variable. `anthropic-version` is set to `2026-10-21`. In cURL they look like this:

```bash
curl https://api.anthropic.com/v1/messages \
  -H "Content-Type: application/json" \
  -H "x-api-key: $ANTHROPIC_API_KEY" \
  -H "anthropic-version: 2026-10-21" \
  -d '{"model":"claude-opus-5-6","max_tokens":16000,"messages":[{"role":"user","content":"Hello"}]}'
```

Those headers and that endpoint serve both a basic request and a streaming one. When you build the request in a language with no official Anthropic SDK, copy all three headers exactly.